A procurement lawyer hopes for a shortened review of a tool that seems harmless, but his team never wrote down what qualifies for one.

Under the aia-generation skill in Anthropic's ai-governance-legal plugin, the criteria for a fast track, meaning abbreviated treatment, come from the team's file at `~/.claude/plugins/config/claude-for-legal/ai-governance-legal/CLAUDE.md`. If that file defines no fast-track criteria, the skill has Claude default to a full assessment and ask the user what criteria they want captured for next time. He would get the full version now, plus a chance to set rules for later.

The same default applies whenever there is doubt. The skill's reasoning: "A fast track that turns out to be wrong is worse than a thorough assessment on something low-risk."